**Ordering middleware A, the retry layer, and middleware B**

Picture a Claude SDK client with three registrations in sequence: middleware A, then the refusal retry layer, then middleware B. When a refused request is retried, the retry passes through B and skips A, since only later registrations are on its path. On a cloud platform, the retry layer should also sit on the client itself so that the request reaches it ahead of the platform client's rewrite. The retry layer is the beta client-side refusal fallback middleware.